Back from four days at a trade fair, Mei, who owns a ceramics studio, types "catch me up on the business" to Claude. She doesn't know any skill names.

That phrase is one of the listed triggers for business-pulse, the one-page snapshot skill in Anthropic's small-business plugin. The skill is meant to start when an owner asks how the business is doing, wants a snapshot, a daily brief or a Friday recap, or says anything like "what am I missing" or "catch me up on the business."

One kind of request takes a different route. If Mei asks for a start-of-week briefing, it goes to `/monday-brief` instead. She still gets the pulse that way, because `/monday-brief` runs business-pulse as its first link.